**I keep losing track of which Claude Code sessions I have running in the background. Is there some kind of overview?**

There is. Run this from your shell:

```bash
claude agents
```

It gives you a single screen for your background Claude Code sessions, so they are gathered in one place when you have several pieces of work going at once. Note that you launch it from the shell rather than typing it as a slash command inside a session. Also be aware of its status: `claude agents` is still a research preview.